A retailer runs an inventory-forecasting assistant on Claude Platform on AWS and a product-copy generator on Claude Platform. Its architect is writing a change plan and wants to know which actions permanently start a record of Anthropic staff access in each place.

That record is Access Transparency, and it can't be turned off once on. It starts one workspace at a time, with triggers that depend on the platform:

- **Claude Platform on AWS:** turning on Enterprise Frontier Safeguards (EFS, in beta) for the workspace, or attaching a customer-managed key to it.
- **Claude Platform or Claude Models on Google Cloud (Anthropic managed):** turning on EFS, attaching a customer-managed key, or turning off Anthropic Human Review for that workspace.

The plan lists two triggers for the forecasting workspace and three for the copy generator's workspace.